While reviewing a colleague's pull request, Amara notices code that changes an existing container of credentials by sending an HTTP method picked out of habit from other APIs. She wants to check which method the Claude API expects. In the beta Vaults API, where such a container is a vault, an update is sent with POST.

Reading and changing one vault share a path that carries the vault's identifier:

```
GET  /v1/vaults/{vault_id}    Retrieve a Vault
POST /v1/vaults/{vault_id}    Update a Vault
```

Amara's review comment can be short: fetch the vault with `GET /v1/vaults/{vault_id}` and update it with `POST /v1/vaults/{vault_id}`. The `vault_id` in the path is what separates this update from `POST /v1/vaults`, which creates a new vault.